**Does an ELA lesson plan from `k12-lesson-plan-creation` keep the same headings whether it's for first grade or twelfth?**

Yes. Anthropic's `k12-lesson-plan-creation` skill uses one five-section structure for English language arts lesson plans in all grade bands:

1. At a glance
2. Learning goal
3. Vocabulary & anticipated challenges
4. Lesson sequence
5. If you adapt this lesson

The phases inside "Lesson sequence" are what vary, since they follow the arc for the lesson's grade band (K–2, 3–5, 6–8 or 9–12). A first-grade plan and a twelfth-grade plan therefore share these five headings in the same order.